Asana's question-answering agent, which handles product questions from a shared Slack channel, also acts on repetition. If the same question keeps coming up and the agent keeps posting the same record, it creates a task for the enablement team to update the training material and documentation. Anthropic's September 29, 2026 article says the process frees the enablement team's time for strategic, higher-priority work. It also informs the business: many questions on one topic around a new product tell the team to focus extra training or information there.